If a Claude API list call seems to return fewer items than you expected, check whether you awaited it. In the Anthropic TypeScript SDK, awaiting a list method fetches just one page and puts that page's items in `page.data`. To continue by hand, test for more with `page.hasNextPage()` and load the following page with `await page.getNextPage()`.

```typescript
let page = await client.messages.batches.list({ limit: 20 });
for (const messageBatch of page.data) {
  console.log(messageBatch);
}

while (page.hasNextPage()) {
  page = await page.getNextPage();
  for (const messageBatch of page.data) {
    console.log(messageBatch);
  }
}
```